**Do I have to parse error strings by hand with the Claude API?**
*A previous vendor only gave us free-text failures, so I'm bracing to write regexes.*

You have more to work with here. The Claude API returns HTTP status codes, errors in a structured response shape, and request IDs. A rejected `anthropic-beta` value (the header for experimental features) illustrates all three: the status is `400`, the JSON body nests an `error` object with `type` set to `"invalid_request_error"` plus a `message`, and a top-level `request_id` identifies the call. If you use Anthropic's client SDK instead of raw HTTP, it provides typed exceptions, so your code can handle failures by exception type instead of matching text.